Anthropic's Founder's Playbook cites a figure on why startups fail: even before the current era of agentic coding, 42% of startups failed because they built something nobody wanted. The playbook predicts that this failure rate will climb. Its reason is that agentic coding tools like Claude Code have drastically collapsed the distance between "I have an idea" and "I have a product."